**Q: Out of Unix habit, my memory handler refuses to remove non-empty folders, the way `rmdir` does. Reasonable?**

That differs from the recommended behavior. The `delete` command of the Claude API memory tool covers both files and directories, and a directory is removed recursively, along with everything inside it. A file deletion looks like this, and a folder path goes in the same `path` field:

```json
{"command": "delete", "path": "/memories/old_file.txt"}
```

The refusal belongs on a different case, which is the root. Claude's tool description says that it cannot delete the `/memories` directory itself, so your handler should reject any `delete` whose path is the memory root. A subfolder such as `/memories/archive` is removed with all its contents.